Getting a token and being allowed to use it on a given endpoint are separate steps on Claude Platform. A workload can complete its Workload Identity Federation exchange without error and still receive 403 from a Claude API request. The cause is that the minted token's scope does not cover that endpoint. Review the federation rule that matched the JWT, and in particular its `oauth_scope`.